According to the `reg-gap-analysis` skill in the AI Governance plugin of Anthropic's claude-for-legal repository, pinpoint citations carry the highest fabrication risk. The term covers specific article numbers, annex references, subsection letters, paragraph numbers and standard-clause references, all of which should always be verified against a primary source. The skill singles out the EU AI Act, noting that its article numbers shifted during consolidation, so each pinpoint cite to the Act should be checked against the Official Journal text.